**Q: Patched my harness to pass effort and thinking. No errors. Launch the full grid?**

Not yet. The sweep guide in the eval-audit-and-sweep skill, written for Anthropic's "Picking the Right Model" workshop, calls for a small check first. Run two or three tasks with the knob on, run them again with it off, and compare the output-token counts or the latency. Those figures should actually differ between the two settings. If they come out the same, the parameter is probably being dropped somewhere in the call chain. Launch the full grid of models and parameter settings once the on and off runs show that difference.